Ending an organization's paid access to Claude on the Team plan is limited to two roles. If a regular member of the organization looks for a way to cancel, the action isn't theirs to take; the person who can do it is an Owner or the Primary Owner. Either of them can cancel the Team plan subscription for the whole organization.